**Exact strings to memorize: session transcript paths and the workspace header**

Small spelling errors break API calls. These cards cover literal values introduced on Claude Platform in August 2026.

**`/v1/compliance/apps/sessions/remote`**
A `GET` here lists Cowork sessions that were started on claude.ai web or mobile. Appending `/{session_id}/messages` returns the transcript of one of them. The Compliance API gained both calls on August 3, 2026, in beta for Claude Enterprise organizations.

**`/v1/compliance/apps/sessions/local`**
This path covers Cowork and Claude Code sessions that run on users' machines, and it arrived on August 11, 2026, likewise in beta for Claude Enterprise organizations. It came with three `GET` forms: the bare path for an organization-wide list, `/{session_id}` for one session's metadata, and `/{session_id}/messages` for the transcript. On August 26, 2026, the session endpoints left beta for Cowork and Claude Code sessions.

**`read:compliance_user_data`**
Both path families require this scope. They are called with the Compliance Access Key the organization already has.

**`anthropic-workspace-id`**
This is a response header of the Claude API, present since August 11, 2026. It tells a developer which workspace the request's credential, whether an API key or an access token, resolved to.

**`wrkspc_`**
Workspace IDs in that header begin with this prefix. The header also reports the ID when the credential resolves to the organization's default workspace.

*Check yourself:* which family would hold the transcript of a Claude Code session on a developer's laptop? The answer is `local`, fetched through the `/messages` form.